# Design note: why the MCP Inspector tests Server Card CORS from two places

The MCP Inspector web client is a browser page backed by a small Node server. Its **Server Card Hosting Checks** report, available since version 2.21.0, examines how a Server Card (the JSON description of a remote MCP server) is served, and it uses both halves of the application for CORS.

The backend's probes can read every header of a response, so they can name precisely what is absent. **CORS preflight** sends `OPTIONS` with an `Origin` and inspects the Status along with `Allow-Origin`, `Allow-Methods` and `Allow-Headers`. **CORS on GET** sends a `GET` with an `Origin`, inspects `Allow-Origin`, and confirms that `Expose-Headers` includes `ETag`.

Enforcement of CORS happens only in browsers, however. For that reason **CORS (this browser)** performs an actual `fetch` from the Inspector page and records two outcomes: whether the page could read the card, and whether it could read the card's `ETag`. This browser result is the ground truth, while the backend probes explain which header to fix.

A missing CORS header is graded as a failure, since failures mark unmet requirements; a schema error is another. Warnings mark recommendations the host missed, such as plain HTTP, a wrong media type or a different `Cache-Control`. The grades follow the ext-server-card discovery guidance, and the `sep-2127-server-card` conformance scenario decides wherever that guidance leaves a choice.

The split has a consequence for the command line. The Inspector CLI's `server-card/check` runs the same checks but leaves out the browser group, so the ground-truth probe is available only in the web client. There, the **Checks** header totals the results and **Requests** lists each request sent during the run.